**Enabling Claude Tag for a channel**

Claude Tag, the feature that lets people mention `@Claude` in Slack, is enabled for a channel by the Claude organization admin. The sign that this step is still needed is a mention that sends normally and gets no answer from Claude. A user in that position should ask the Claude organization admin to enable Claude Tag for the channel and send that admin the setup guide.